A junior developer pastes a full hostname into `CLOUD_ML_REGION` where `europe-west1` belonged, and Claude Code ends up using `us-east5`, a region he never typed.

On Google Cloud's Agent Platform (formerly Vertex AI), Claude Code checks whether a region value has the shape of a region or location name. A value that doesn't, for instance one containing a dot, slash, or space, counts as unset. What replaces it depends on the variable:

- `CLOUD_ML_REGION`, the general location setting, falls back to `us-east5`.
- A per-model `VERTEX_REGION_CLAUDE_*` variable first falls back to the variable named in its row of the environment variables reference, if there is one, and then to `CLOUD_ML_REGION`.

His fix is a bare region name:

```bash
export CLOUD_ML_REGION=europe-west1
```